**Seeing which MCP server answered a tool call**

After a tool runs through `tools/call`, the reply can say which server produced it. In a Model Context Protocol (MCP) 2026-07-28 example, a server reports its name as `travel-server` and its version as `1.0.0`. The result object has four fields, `resultType`, `content`, `structuredContent` and `_meta`, and the server's identity is found in the last of these, under `io.modelcontextprotocol/serverInfo`:

```json
"_meta": {
  "io.modelcontextprotocol/serverInfo": {
    "name": "travel-server",
    "version": "1.0.0"
  }
}
```